`requires_action` affects the number of OpenTelemetry turn spans that a turn produces in Claude Managed Agents, a beta feature with the header `managed-agents-2026-04-01`. In a session with async tools, a turn that goes idle at `requires_action` has more than one turn span. The cause is the scope of the span: each turn span covers a single period of the `running` status, and going idle ends that period while the turn is still unfinished.